**Credits switched on, but the long-context message keeps showing**

Beatriz is a researcher feeding a very large codebase into Claude Code. Midway through a session she was told she needed credits for the larger context, so she turned them on, came back to the same terminal, and wondered why nothing had changed.

The message she saw is "Usage credits required for 1M context". Claude Code 2.1.268 (September 10, 2026) updated it to say that usage credits turned on mid-session take effect after restarting Claude Code.

So Beatriz does not need to enable the credits a second time. Once usage credits are on, she restarts Claude Code, because a session that was already running when she turned them on does not pick them up until then. The September 10, 2026 change was to the wording of the message, which now states this restart step.